**How to build and share a Claude-powered artifact app**

A Claude-powered app is an artifact, created by Claude in the Claude app, that calls Claude through an API. The steps below follow Anthropic's article of July 25, 2025.

1. **Check the plan.** The article listed the capability as a beta for users on the Free, Pro, Max, and Ultra plans. An update dated July 31, 2025 added the Team and Enterprise plans.

2. **Turn the capability on.** Building starts in the Claude app, where the user enables the interactive artifact capability.

3. **Describe the app.** The user states what they want to create, and Claude writes the code. Anthropic says that Claude takes care of technical details such as prompt engineering, error handling, and orchestration logic, which leaves the creator free to concentrate on the idea itself.

4. **Look at the code.** What Claude produces is real code that orchestrates complex AI functionality. The creator can see it, modify it, and share it freely.

5. **Give feedback.** As the work continues, the user reports what is wrong or what should change, and Claude can debug and improve its own code in response.

6. **Send the link.** Once the app is ready, it can be shared instantly through a link. There is no deployment process to complete first.